Oskar builds a help bot for a chain of climbing gyms and wants brief answers of a paragraph or two. Looking at the TypeScript version of the Model Context Protocol (MCP) "Build an MCP client" tutorial, he is tempted to shrink the output limit to a few hundred tokens, since that seems to match the length of the visible reply.

The tutorial sets these constants:

```typescript
const ANTHROPIC_MODEL = "claude-haiku-5-5";
const MAX_TOKENS = 10000;
```

The figure is generous for a reason. The model `claude-haiku-5-5` thinks adaptively unless told otherwise, and `max_tokens` caps the thinking and the reply together. A limit sized only for the answer Oskar expects to read ignores the share that thinking uses. The value has to leave room for both, which is why the tutorial's `MAX_TOKENS` is `10000`. Oskar keeps that number for his `claude-haiku-5-5` client.